Before concluding that your organization lacks permission to create Verification Portal enrollment links, double-check the user profile ID you sent. The Claude API responds with the same status whether link creation isn't enabled for the organization or the profile ID matches nothing it can find. That shared status is the `404` from `POST /v1/user_profiles/{id}/action_urls`, and the ID is the cause to rule out first.